The use-reviews-in-listing skill comes with Review Replies for Etsy, a plugin in the Claude marketplace. It takes what buyers say in Etsy reviews and uses it to improve a listing in three ways: answering common questions, fixing unclear facts and using buyers' own words. Per the plugin's listing, it is meant for a seller who wants to turn reviews into better descriptions or FAQs.